**Q: If the Claude API can't resume from my token, does it quietly regenerate the turn from the beginning? I'd like to detect that.**

There is no silent restart to detect. Under Resumable Messages (beta, Claude Platform), when the API can't resume the turn it returns an error and does not start the turn over.

For the 400 `invalid_request_error` responses, read `error.details.error_code`. It holds a code beginning with `resumption_`: `resumption_request_changed`, `resumption_token_invalid`, `resumption_token_unusable` or `resumption_token_required`. Each one points to its own fix, so branch on that field. Starting the turn again is something you do yourself, by sending the request with no token and without the turn's blocks.